No simple score reliably tells a team whether a legal summary is good. The task often has no objective metric, and what satisfies one reader may disappoint another. A team building on Claude handles this difficulty by naming its standards before development starts. The standards worth considering ask whether the summary is factually correct, legally precise, concise, consistent across documents, readable, and unbiased and fair. These six form the suggested success criteria for legal summarization with Claude.